**I assumed a stale pagination token would just error out. I paused a Compliance API local session listing on Friday after a retention overrides 503; can I resume it Monday?**

The request will go through, and that is the risk. On the local session list endpoint (sessions run on users' machines), a page token older than 24 hours is still accepted, but it is re-evaluated against the current retention boundary. A walk parked over the weekend can therefore skip sessions when you resume it, with no rejection to warn you.

Discard the token and start the listing again without the `page` parameter. Alternatively, narrow the `created_at` window until the request succeeds, and export the skipped range separately on a later run.